On her laptop, a developer at a parking-payments company sets a fresh admin token and runs her spending query, yet the request goes out under the everyday key from her shell profile.

This is how the Anthropic SDK and the `ant` CLI resolve credentials: when `ANTHROPIC_API_KEY` and `ANTHROPIC_AUTH_TOKEN` are both set, the API key wins. To call the Usage and Cost Analytics API (beta) with an access token, such as one with the `org:admin` scope for a Claude Console organization, she has to set the token variable and also remove the key variable:

```bash
export ANTHROPIC_AUTH_TOKEN="<token>"
unset ANTHROPIC_API_KEY
```

If she switches to raw HTTP, the token travels in an `authorization: Bearer` header, which takes the place of `x-api-key`. She must then add the `anthropic-beta: analytics-usage-cost-2026-08-24` and `anthropic-version` headers herself.